**`/apps/web:deploy` and directory-qualified skill names in Claude Code**

A directory-qualified name such as `/apps/web:deploy` runs a nested skill in Claude Code. A nested skill is a `SKILL.md` folder stored in a subdirectory's `.claude/skills/`, here `apps/web/.claude/skills/`. The qualified form matters when the nested skill's directory name matches another skill's name, for example a `deploy` skill at the repository root. Neither skill is dropped: `/deploy` runs the root skill, and `/apps/web:deploy` runs the nested skill on its own. The nested skill's description names the directory it applies to.